**Q: About to delete our SSO connection for Claude and Claude Console. Anything to do first?**

Yes: check the two enforcement toggles. If **Require SSO for Claude** or **Require SSO for Console** is on, turn it off before you disconnect single sign-on (SSO). Both are in the **Authentication** section of the **Organization and access** page. Skipping this step can leave people blocked from signing in until the change takes effect.

Once both are off, go to "Manage SSO" and delete the connection. The order is the same for Team plans, Enterprise plans and Claude Console organizations. Bear in mind that the deletion is permanent and that it signs out everyone whose email address is on your verified domains.